**Q: I often begin something in Claude and then need a colleague, or a different assistant, to finish it. How does Jetpost handle that?**

Handing off work is one of the features on Jetpost's listing in the Claude marketplace. You start a task in Claude and then pass it either to a teammate or to another AI tool. The listing claims that "nothing gets lost" in the handoff, and the reason it offers is that "Every note carries the full context." It also names AI handoffs between Claude, ChatGPT and other assistants among the uses that the plugin suits.